**Q: I'm an IT admin. We deploy Claude Code managed settings on the Windows side, but some developers run Claude Code inside WSL. Can WSL pick up the same settings?**

Yes, through a policy key. Claude Code 2.1.118 (April 23, 2026) let WSL (Windows Subsystem for Linux) on Windows inherit Windows-side managed settings via `wslInheritsWindowsSettings`.

The inheritance runs in one direction as described: Claude Code in WSL takes on the managed settings defined on the Windows side. Because the key was introduced in 2.1.118, have developers run `claude --version` inside WSL to confirm that the installation there is on that release or later.